`BetaJSONSchemaOutputFormat()` is a function of the Claude Go SDK that is used on the beta API. Passing a map-based JSON schema through it has the SDK transform that schema. It applies to structured outputs, the Claude API feature that makes Claude's response follow a JSON schema sent with the request, in cases where the schema is written as a Go map such as `map[string]any`.